A man who sews dog bandanas already has a few items in his online shop. His questions are about what comes next: offering the bandanas in small and large, letting buyers add a pet's name, making a near twin of an existing entry, and improving the text on a print-on-demand tote bag.

The Create Listing for Etsy plugin, found in the Claude marketplace, does more than build new Etsy listings from a photo. It can add sizes and colours to a listing, which covers the small and large bandanas. It can add personalization, which covers the pet's name. It can copy the seller's own listing for the near twin. And if the tote bag is a Printify product, the plugin can write text for it.